The Artifact tool in Claude Code accepts asset uploads up to a size limit for each file. Claude Code 2.1.333 (November 30, 2026) raised that limit to 32 MiB. Before the release, the ceiling was 20 MiB, so a 25 MiB asset, for example, went from being over the limit to being within it.